**When a translated rulebook outgrows 128K tokens**

A tabletop game publisher translates campaign books with Claude Sonnet 5. The longest would need around 200K tokens of output, so the developer stitches several replies together and spends hours smoothing the seams. Nobody needs the result immediately.

The synchronous Messages API limits Claude Sonnet 5 to 128K output tokens. The Message Batches API has a higher ceiling in beta: up to 300k output tokens when the request carries this beta header:

```
output-300k-2026-03-24
```

The developer submits the translation to `claude-sonnet-5` as a batch with that header, and the book fits in one response. The higher limit belongs to batches; synchronous calls stay at 128K. The header also works for Claude Opus 5.5, Opus 5, Sonnet 5.5, Haiku 5.5, Opus 4.8, Opus 4.7, Opus 4.6, and Sonnet 4.6.